**Q: Got the JSON back from Claude using the plugin-dev agent template. Where does each piece go?**

Create the file `agents/[identifier].md`, using the agent's `identifier` as the file name. The AI-Assisted Agent Generation Template in the plugin-dev plugin for Claude Code maps the three JSON fields as follows. The `identifier` value fills `name` in the frontmatter, which is the block between the `---` lines. The `whenToUse` value fills the frontmatter `description`. The `systemPrompt` value becomes the Markdown body underneath.

```markdown
---
name: [identifier from JSON]
description: [whenToUse from JSON]
model: inherit
color: [choose: blue/cyan/green/yellow/magenta/red]
tools: ["Read", "Write", "Grep"]  # Optional: restrict tools
---

[systemPrompt from JSON]
```